**Why an MCP client repeats its capabilities**

Once the initialization handshake is gone, a Model Context Protocol (MCP) server has no one-time negotiation that tells it what optional features a client supports. It still needs that knowledge for each transaction. SEP-2575 (created 2025-06-18) solves this by making the client declare its capabilities with each and every request, as a MUST-level rule. The mechanism is known as per-request client capabilities. Since SEP-2575 is a historical record of a Final proposal, later changes appear only in the current specification and its changelog.